The Claude data export that is emailed when a personal account closes can't be repeated by the user. If its link has expired or won't open, the user should contact Support soon, because once the account's data is deleted the export can't be sent again. In some cases an owner of the user's organization may need to reach out to Support on the user's behalf.